A brewery's lone systems administrator has been asked to connect agents to the in-house Git server that holds the fermentation monitoring code, and he wants the whole checklist before touching anything.

Self-hosted Claude Managed Agents needs four steps to allow a Git host:

1. In the settings file, put the host in `git.allowed_hostnames` and the pushable branches in `git.allowed_push_refs`.
2. If the hostname resolves to a private address and he controls its DNS records, also add it to `git.private_hostnames` without a port. If someone else controls them, use the host's IP address in step 1 and in repository URLs.
3. If the host uses a private certificate authority, trust that authority.
4. Apply the change.

Agents can force push to the allowed branches and erase their history. Only the Git host can block that, so he protects important branches there.